**Worked example: reviewing work orders on Infor M3**

Suppose a planner at a plant on Infor M3 asks the Claude for Manufacturing plugin what the labor on some recent work orders cost. The plugin's `shared/erp-connectors.md` file directs each step of the answer.

**Which orders are closed?** The skill reads the work orders with `PMS100MI_SearchMO` and `PMS100MI_Get` and looks at the name in `WorkOrderStatus`. An order showing `OrderCompleted` is closed, and so is one showing `OrderReady`.

**Which time fields apply?** Operation standards and actuals come from `PMS100MI_LstOperations`. The skill takes `SetupTime`, `RunTime`, `UsedLaborSetupTime` and `UsedLaborRunTime`. It leaves `RunTimeHours` alone, since the file says that this field, despite its name, is not hours and is never to be used.

**What unit are the times in?** The skill checks `### ERP scope` in the plant profile. M3 sets the time unit per work center, so the plugin asks for it during onboarding and never assumes one. Two outcomes are possible:

- If the unit is recorded, the four fields are read in that unit.
- If it is not yet recorded, the times are reported as read, marked unit unconfirmed, and are not costed.

In the second case the planner sees the raw times but no cost figure based on them.

**A follow-up request.** The planner then types "release MO 4001015937", asking for a manufacturing order to be released. That is a write to M3, so the skill is told to reply with a draft of the change for a person to make in M3, and to state that nothing was changed.